Sample size per arm and overall, the number and spread of sites, a description of every study arm, and the lengths of enrollment, treatment, follow-up and the whole study all belong in one place under the clinical-trial-protocol skill in Anthropic's anthropics/healthcare repository. The same place records the allocation ratio (for example 1:1), stratification factors if any, who is blinded and at what level, randomized versus single-arm and controlled versus uncontrolled design, and the phase (Phase 2 or 3 for a drug, Pivotal for a device, or N/A). That place is subsection 4.1, Overall Design.